Finance at a florist-delivery marketplace wants the coding agent's bill cut by next month. The agent uses Claude Sonnet 5.5, and an engineer proposes asking the model to work one level less hard.

That change means lowering effort, the per-request level on Claude Platform that exchanges cost for intelligence, from Claude Sonnet 5.5's default of `high` to `medium`. Anthropic measured exactly this on September 24, 2026, on its internal agentic-coding benchmark of 370 repository tasks, with one attempt per task and no advisor model. At `high`, Claude Sonnet 5.5 scored 77.8% for $0.33 USD per attempt. At `medium`, it scored 62.7% for $0.16 USD, about 48% of the cost and about 15 points lower.

Effort is a tradeoff, so the engineer should first apply the levers that leave quality alone: prompt caching and trimming unneeded tokens.